**Once the missing `wag` credentials are re-created after a restore, am I done? Self-hosted Claude Managed Agents, rolled back to a release with grants.**

Two jobs remain after a restore. Repeat each deletion that you made after the backup was taken, and if you had stopped an agent's access, stop it again. With workload authorization grants (beta), stopping access means removing the MCP server's entries and toolsets from the agent and from each subagent that any of its versions lists, having the authorization server refuse them and revoke their tokens, restarting your servers, and revoking any other vault credential for that MCP server where it was issued. Finish both jobs before putting back the hosts removed for the rollback.